**Q: `suspended` vs `blocked` on a Claude API user profile: what's the difference?**

Both are values of `external_user_details.account_status`, which records the status of the entity's account on your own platform. `active` means your platform has neither restricted nor barred the account. `suspended` means you have restricted it and may restore it. `blocked` means you have barred it. A customer whose account you paused and might reinstate would be sent to `POST /v1/user_profiles` like this:

```json
{
  "external_user_details": { "account_status": "suspended" }
}
```

The field is optional. The `external_user_details` object that contains it is not accepted under the legacy `user-profiles-2026-03-24` and `user-profiles-2026-08-18` beta headers.